**Q: We'd love to try Chainguard's vulnerability hunting, but our company doesn't have Mythos access. I assume that rules us out?**

It doesn't. Chainguard's Claude Marketplace listing describes this case under the heading "Mythos without Mythos access." Teams get the benefit of Mythos vulnerability hunting on their own applications without needing their own access to Mythos. The hunting happens through Chainguard's harness, which lets Mythos search a live build of the application for exploitable vulnerabilities inside Chainguard's isolated environment. Your team receives the results as reports and custom remediation recommendations, and a Chainguard engineer reviews and approves each fix and report before it reaches you.